**Can Claude trade through this plugin?**

Before connecting her crypto exchange account to Claude, a retired teacher named Helen has one question: could a loosely worded message end up buying something or cancelling an order she meant to keep?

For the Revolut X plugin in the Claude marketplace, the listing answers directly: "It does not place, replace, or cancel orders." What the plugin does is help Claude look up and read information, such as balances, working and finished orders, an order's fills, and live market data.

The tool names fit that description. All 15 listed tools start with the prefix `revx_get_`, for example:

```
revx_get_balances
revx_get_order
revx_get_tickers
```

Helen can therefore ask Claude about an order through the Revolut X plugin, but placing a new order, replacing one or cancelling one has to be done some other way.